`tools` is the Claude API request parameter that carries tool names, descriptions and schemas, and all three consume tokens. This Python definition therefore adds to a request's input:

```python
tools = [
    {
        "name": "get_weather",
        "description": "Get the current weather for a given location.",
        "input_schema": {
            "type": "object",
            "properties": {"location": {"type": "string"}},
            "required": ["location"],
        },
    }
]
```

Two content block types add tokens as well. `tool_use` blocks, which hold Claude's calls, count in both requests and responses. `tool_result` blocks, which return a tool's output to Claude, count in requests.